**`"."` as a plugin `skills` path**

`"."` became an accepted value for a plugin's `skills` path in Claude Code 2.1.221, released August 4, 2026.

```
"."
```

Alongside that change, the validation error for a root-level `SKILL.md` file was reworded. It began suggesting the use of the plugin root, so the error offers a way forward for a plugin with `SKILL.md` at its top level.